In the Claude marketplace, a Verified developer tier means that Anthropic has verified the identity of the developer behind a plugin. Shark Bunny Studio Pte. Ltd. has a plugin with that tier, filed under the Travel and Websites categories. That plugin is ANJU Singapore Property Search, which searches Singapore homes for sale and for rent on ANJU (anjuspace.com).